**False advertising in the infringement-triage skill**

The trademark mode of `/ip-legal:infringement-triage`, a skill in the ip-legal plugin of Anthropic's claude-for-legal repository, includes a false-advertising check for matters prompted by a competitor's comparative ad or a claim about product attributes. It applies Lanham Act § 43(a), codified at 15 U.S.C. § 1125(a), and walks five elements: materiality, falsity or misleading nature, deception, commercial speech and injury. The skill tells Claude to flag the statement as literally false, implicitly false or puffery, and to note what substantiation evidence the claimant has or needs. Puffery is not actionable.